Mid-market and enterprise companies in 33 countries are the customer base claimed by one spend management platform in its Claude marketplace listing. Its headquarters is in London, with further offices spread across Europe and the US. The company is Payhawk, whose plugin brings spend management into Claude.